Pro, Max and Ultra, the paid individual plans for Claude, each add ten features that the Free plan lacks. These are handing off and scheduling tasks, Claude Data, Claude Code, Claude Duet, Claude for Google Workspace (beta), Claude for Microsoft 365, Claude for Microsoft Outlook, Claude in Chrome, Claude Science and Research. Claude Duet's availability also depends on the subscriber's billing country.